**Q: We split staging and production into separate Claude workspaces. Can one credential span both? I assumed federation would, being the enterprise-sounding option.**

Workload Identity Federation won't. Its short-lived access token is scoped to one workspace in your organization. CLI sign-in with the `ant` tool has the same limit, covering only the workspace selected at login, and so does App Attest for iOS and macOS apps.

Among the four ways to authenticate to the Claude API, the Developer API key is the only one that can reach several workspaces. It can also be limited to just one. This is the secret that the Claude Console simply labels an "API key" and lists on its **API keys** page; you create it and send it with each request.